**Handoff note: OpenTelemetry for our Java and C# Claude services**

You are inheriting two services that call Claude, one through the Anthropic Java SDK and one through the C# SDK. These points cover their tracing.

*Startup order.* Each service must register its tracer provider ahead of the first SDK call that we want traced. The provider is the OpenTelemetry object responsible for creating spans and passing them to the exporter.

*Choosing the provider.* The SDK sends spans to the application's registered provider by default, and our API calls need no changes. To choose a specific provider, Java uses `tracerProvider`, as TypeScript and PHP do, and C# uses `AddSource("com.anthropic.sdk.csharp*")`. Python's name is `tracer_provider`, Go's is `option.WithTracerProvider()` and Rust's is `OpenTelemetry::tracer_provider()`.

*Exporting.* Both services still print spans to the console. To reach our observability platform, put an OTLP exporter that points to it in place of the console exporter. In the OpenTelemetry docs, read the .NET exporters page for C# and the Java SDK configuration page for Java.

*Headers.* Propagation of trace context and baggage headers is on by default. If HTTP client instrumentation in the Java service comes to send them too, use the `propagation` option or `ANTHROPIC_OPEN_TELEMETRY_PROPAGATION=false`. The SDK goes on emitting spans afterward. The C# SDK is the one SDK that lacks this option.

*Silencing spans.* Spans are on unless disabled. Should another library start tracing the SDK, set `ANTHROPIC_OPEN_TELEMETRY=false`, or turn spans off for one client through `openTelemetry` in Java or `OpenTelemetry` in C#. The counterparts elsewhere are `Anthropic(open_telemetry=False)` in Python, `option.WithoutOpenTelemetry()` in Go and `.open_telemetry(false)` in Rust.